**Why a rule can drop out of context after Claude Code compacts**

A rule that was in context earlier in a Claude Code session may be gone after the conversation is summarized. The cause is how some instructions arrive: they enter the conversation history on demand, so the summary can absorb them, and they return only when loaded on demand again. The instructions affected are path-scoped rules (those with `paths:` frontmatter) and the CLAUDE.md and `.claude/rules/` files inside a subdirectory.